A data engineer whose coding sessions have grown longer assumes the assistant must now be failing more often to reuse context it has already stored. Longer sessions with more material seem like they should make that reuse break more frequently.

Anthropic reported the opposite for Claude Code. In its article on Claude Opus 5.5 and context-heavy sessions, Anthropic acknowledged that the trend toward longer, higher-context sessions would lead one to expect a higher rate of cache misses, meaning input that is not read from cache. Instead, input that misses the cache decreased by more than 50%. Anthropic said this is less specific to Opus 5.5 and more the result of many Claude Code features added over the preceding six months, such as changes that make the cache harder to break by accident and more useful for longer-running and delegated sessions.